**Security briefing: what Claude Code closed in 2.1.113, 2.1.116 and 2.1.117**

Anthropic's changelog for Claude Code lists several tightenings across three releases. They concern permission rules (allow and deny patterns for the Bash tool, which runs shell commands), the sandbox, and plugin sources.

*Deny rules.* As of 2.1.113, a Bash deny rule matches a command even when it is wrapped in `env`, `sudo`, `watch`, `ionice`, `setsid` or a similar exec wrapper.

*Allow rules.* Two allow patterns were narrowed in that release. `Bash(find:*)` stopped auto-approving `find -exec` and `-delete`. Under `Bash(rm:*)`, the macOS paths `/private/{etc,var,tmp,home}` count as dangerous removal targets.

*Transcript display.* A multi-line Bash command that opens with a comment line has been shown in full in the transcript since 2.1.113. The changelog describes this as closing a UI-spoofing vector.

*Network.* The setting `sandbox.network.deniedDomains` arrived in 2.1.113. A domain listed there is blocked even when a broader wildcard in `allowedDomains` would otherwise let it through.

*Sandbox auto-allow.* Until 2.1.116, sandbox auto-allow could bypass the dangerous-path safety check. The fix restored that check for `rm` and `rmdir` aimed at `/`, `$HOME` or other critical system directories.

*Marketplaces.* Plugins come from marketplaces, and two managed settings govern them: `blockedMarketplaces` and `strictKnownMarketplaces`. Version 2.1.117 began enforcing both at four points, namely plugin install, update, refresh and autoupdate.